The receptor PD-1 binds its ligand at a face carried by the ligand's N-terminal IgV domain. This ligand belongs to an immune checkpoint, and it is blocked by several approved antibody drugs. Its gene is *CD274*, and its name is programmed death ligand 1, or PD-L1. Anthropic's Binder Gauntlet sample, in the life-sciences repository, takes the human IgV domain as the target for a first miniprotein binder design run.